**I set `ANTHROPIC_OPEN_TELEMETRY_TRACES_CONTENT_MODE=content`, so surely any streamed Claude reply gets recorded on the span, however I consume it?**

Content mode, which includes prompts and responses in Anthropic SDK spans (the default is `metadata_only`), is required but isn't sufficient for streams. The `anthropic.messages.create` span carries the model response only if you read the stream through a specific method:

| SDK | Method |
| --- | --- |
| Go | `Messages.NewStreaming()` |
| Java | `messages().createStreaming()` |
| C# | `Messages.CreateStreaming()` |
| PHP | `messages->createStream()` |
| Rust | `create_stream(params).accumulate()` |

In the remaining SDKs, Python among them, the method is `messages.stream()`. When a streamed request's span is missing the response, look at which call your code uses to read the stream and switch to the one for your language.